**When Claude can edit a second folder but ignores its configuration**

A developer who gives Claude Code access to a second repository may find that Claude edits its files while most settings in that repository's `.claude/` folder have no effect. This is the expected behavior. File access and configuration discovery are separate, and Claude Code grants the first without most of the second. Only a short list of configuration types carries over, and that list covers folders attached through `/add-dir` in a session or `--add-dir` on the command line. A folder attached this way is called an additional directory.